A Claude Managed Agents session may stop at a tool call and wait for a decision from the developer. The application gives that decision from its event-stream loop, the code that iterates over session events as they arrive. One policy that leads to such pauses is `auto`, which pauses when it reaches no determination on a call; the PHP SDK sets it with `BetaManagedAgentsAutoPolicy::with()`. An application using this policy therefore needs a loop prepared to respond.